**Terminal person here. Any CLI way to list what a Claude Managed Agents session has mounted, without writing SDK code?**

Yes. The command-line equivalent for Claude Managed Agents (beta) is:

```
ant beta:sessions:resources list
```

It lists a session's resources, such as the GitHub repositories that were mounted at creation. The command corresponds to the REST call `GET /v1/sessions/{session_id}/resources`, the same operation that Python exposes as `client.beta.sessions.resources.list()`. A typical reason to run it is to find a repository resource's `id`, a value like `sesrsc_01ABC...`, which you need for updates such as rotating the repository's authorization token. Listing won't let you alter which repositories are mounted; that takes a new session.